# The Claude Code Setup Plugin

The Claude Code Setup plugin analyzes a codebase and recommends Claude Code automations tailored to it. It lives in the folder `plugins/claude-code-setup` of the GitHub repository anthropics/claude-plugins-official, whose `/plugins` directory holds the plugins that Anthropic develops and maintains. Its author is Isabella He.

The plugin works through a skill that Claude uses to scan the code. From that scan Claude recommends the top 1-2 automations in each of five categories: MCP servers, skills, hooks, subagents and slash commands. The result is a short list for each category rather than a catalog of everything that could be installed.

Two of those categories show what "automation" means here. MCP servers are external integrations. The plugin's README names context7, for docs, and Playwright, for frontend work, as examples. Skills are packaged expertise, and the README's examples are the Plan agent and frontend-design. Frontend work therefore turns up in both lists, once as an external integration (Playwright) and once as packaged expertise (frontend-design).

The skill has one firm limit: it is read-only. It analyzes the codebase but doesn't modify files, so a scan yields recommendations and leaves the project's files as they were. A suggested hook or MCP server is advice about what suits the project, and the skill does not write it into the codebase.